**Worked example: two solo founders with opposite gaps**

Two hypothetical founders illustrate the argument of Anthropic's "The founder's playbook: Building an AI-native startup."

**The domain expert.** The first founder knows an industry thoroughly and has never written code. The playbook holds that in an AI-native startup a person with no engineering background can build production software. It treats this case as the most revolutionary result of AI as central infrastructure, because it unblocks non-technical founders with subject matter expertise. When people with radically different lived experiences join the founding pool, the playbook argues, they take on real problems that the traditional tech-founder pipeline never prioritized or perhaps even noticed.

**The engineer.** The second founder is technically adept but has little business knowledge. In the playbook's account, such a person can easily produce a go-to-market strategy, a financial model and a highly polished pitch deck.

**What both face.** Suppose each is pre-seed and does not know how to structure a cap table (the record of equity ownership), what a defensible product roadmap looks like or what an enterprise software contract should include. The old advice was to find someone who knows, which could consume building time or possibly a chunk of early capital spent on a consultant. The playbook instead offers AI as an "on-call expert for every domain," with three uses that either founder could apply:

1. For deep research, the founder asks for competitive analysis, market sizing or financial modeling.
2. For document drafting, the founder gets help with pitch decks, case studies, investor memos, contracts or PRDs (product requirements documents).
3. As a strategic thinking partner, AI supplies devil's advocate analysis, scenario planning, roadmap optimization and pre-mortems, which are exercises in imagining how a plan could fail.